**A conversation about predictions in a Claude cost search**

Two engineers are running an eval-driven search to cut the cost of a Claude-powered app without losing quality. The newer one has a complaint.

"Why must the optimizer guess results before each round? We are about to measure them."

"Because the guess can be checked," her colleague says. "The proposal gives a point estimate and an 80% interval for every cell, meaning every configuration we will run. It does that twice, for score and for cost. It also names falsifiers, outcomes that would mean the lever is dead and that the optimizer must then declare."

"And when it guesses wrong?"

"We lay the outcomes next to the intervals after the round. After a miss, the next intervals are shifted and made wider. Every round corrects the optimizer's own forecasts that way. In one measured search, both round-2 cells came in just under the intervals. The optimizer acknowledged the miss and re-centered, and the falsifier it wrote down for round 3 is what exposed that the prompt lever had produced no win."

"Could it predict the effect of a prompt edit and an effort cut together?"

"It could write a number, but we could not tell which change caused the outcome. A round moves one lever only, with a frozen arm, so that a gain or a regression has one explanation."

"What if the outcome differs from the baseline by very little?"

"Then the noise bar decides. Before round 1 we ran the unchanged configuration repeatedly and wrote down how big a delta must be to be believed. A smaller difference is not a finding."